# Decision guide: which kind of Claude API tool fits the job?

Tools on the Claude API come in three buckets, separated by where the code runs: user-defined tools, Anthropic-schema tools and server-executed tools. Picking a bucket also settles how much work your application does. The following questions lead to the right one.

**Does the model need to search the web, fetch web content, execute code or search for tools, with Anthropic doing the running?** Use a server-executed tool: `web_search`, `web_fetch`, `code_execution` or `tool_search`. You enable the tool in your request and Anthropic runs the code. You never build a `tool_result` block (the block that carries a tool's output back to Claude) for any of these four.

**Is the job one of the common operations that has a published schema?** Five Anthropic-schema tools cover them:

- `memory` manages scratchpad memory.
- `bash` runs shell commands.
- `text_editor` edits files.
- `computer` controls a desktop.
- `browser` controls a browser.

Anthropic supplies the schema, but your application still executes each call. Prefer these tools to a custom equivalent, because their schemas are trained-in. Claude has been optimized on thousands of successful trajectories that use these exact signatures, so its calls are more reliable and its error recovery is more graceful than with a custom tool that does the same thing.

**Is the logic specific to your application?** Define the tool yourself. You write the schema, run the code and return the results, whether the operation is a database query, an HTTP call or a file write. User-defined tools account for the vast majority of tool-use traffic.

An order-support assistant, for example, could use a user-defined tool to look up orders in its own database and `web_search` for current outside information.